Covering your own team's work with Enterprise Frontier Safeguards (EFS) follows a different path from offering EFS to customers when you're on Claude Models on Google Cloud (Anthropic managed) or Claude Platform on AWS. That work runs in an internal organization, and arranging EFS there is a conversation with the Anthropic account team. On these two platforms, contacting the team takes the place of the Verification Portal.